A wedding photographer asks Claude to build something new for reminding clients about late payments. Anthropic's Small Business plugin may already ship a skill for that, and its `build-agent` skill tells Claude to say so plainly:

```
This is close to what `invoice-chase` already does. Want me to look at whether
it covers your case before we build something new?
```

The skill's capture guide names a second case in which a task shouldn't become a skill: it varies too much to automate. If each of the photographer's jobs went differently, Claude would point out that he would still review each one, which is most of the work, and ask whether a checklist would serve him better. The guide's reasoning is that an unnecessary skill costs the owner trust when it fails. It also clutters the router, the part of the plugin that understands plain-English requests, for every future request.